**Annotated listing: the parts of a tunneled MCP request in the Python SDK**

This Messages API call has `claude-opus-5-6` use a private Model Context Protocol (MCP) server reached through an MCP tunnel, a research preview feature of Claude Platform.

```python
import anthropic

client = anthropic.Anthropic()

response = client.beta.messages.create(
    model="claude-opus-5-6",
    max_tokens=1000,
    messages=[{"role": "user", "content": "Use the hello tool to greet tunnel."}],
    mcp_servers=[
        {
            "type": "url",
            "url": "https://echo.YOUR_TUNNEL_DOMAIN_HERE/mcp",
            "name": "echo",
        }
    ],
    tools=[{"type": "mcp_toolset", "mcp_server_name": "echo"}],
    betas=["mcp-client-2025-11-20"],
)

print(response)
```

**The client's credential.** The request must be made in the workspace where the tunnel was created. Four credentials qualify: a CLI sign-in token for that workspace, a Workload Identity Federation token for it with the `workspace:inference` or `workspace:developer` scope, a Developer API key scoped to it, or an organization-scoped Developer API key with the `anthropic-workspace-id` header set to it. The `workspace:manage_tunnels` scope gives no Messages API access.

**`mcp_servers`.** The entry has the same shape as one for any remote MCP server, and `url` alone reflects the tunnel.

**`tools`.** The `mcp_toolset` entry points at the server by repeating its `name`, here `echo`, in `mcp_server_name`.

**`betas`.** This is the MCP connector's beta, because the body and the `anthropic-beta` header follow that feature's standard format. The Tunnels API has its own beta, `mcp-tunnels-2026-06-22`.

**What is absent.** The listing sends no credential to the `echo` server, and the tunnel adds none, since it only carries encrypted traffic. If the server requires OAuth or a bearer token, supply it through the MCP connector's `authorization_token` option in `mcp_servers`.